**Q: I send custom connector install links to individual Claude users already. Is there an equivalent for an organization Owner who wants to add my MCP server for the whole org?**

Yes. Organization Owners can prefill the org-wide connector dialog through the admin path, `/admin-settings/connectors`, in place of the `/customize/connectors` path used for individuals:

```text
https://claude.ai/admin-settings/connectors?modal=add-custom-connector&connectorName=NAME&connectorUrl=ENCODED_URL
```

The query parameters are identical. `modal` has to be `add-custom-connector`, `connectorName` holds the display name, and `connectorUrl` carries the percent-encoded MCP server URL, such as `https%3A%2F%2Fmcp.example.com%2F` for `https://mcp.example.com/`. Like other install links, this one only fills in the form and doesn't bypass review.